Sorting the settings of an MCP-enabled agent in Claude Managed Agents starts with asking whether a setting defines the agent or starts a session. The agent's name, model, MCP server declarations and tool list define it. In the Go SDK's beta API these are `Name`, `Model`, `MCPServers` and `Tools` on `anthropic.BetaAgentNewParams`. The agent reference, the environment, the credential vaults and the async tools setting start a session, as `Agent`, `EnvironmentID`, `VaultIDs` and `AsyncTools` on `anthropic.BetaSessionNewParams`. A session can override the model, system prompt or tools for itself only, using the `agent_with_overrides` form of `agent`.

```go
sessionParams := anthropic.BetaSessionNewParams{
    Agent:         anthropic.BetaSessionNewParamsAgentUnion{OfString: anthropic.String(agent.ID)},
    EnvironmentID: environment.ID,
    VaultIDs:      []string{vault.ID},
    AsyncTools: anthropic.BetaManagedAgentsSessionAsyncToolsParamsUnion{
        OfEnabled: &anthropic.BetaManagedAgentsSessionAsyncToolsEnabledParams{},
    },
}
```